**What does the sample `Invoice` model contain?**

*I want to copy the invoice model from Anthropic's Python extraction example as a starting point. How many fields, and what type is the date?*

There are five fields, and the date is a plain string:

```python
from pydantic import BaseModel


class LineItem(BaseModel):
    description: str
    quantity: float
    unit_price: float


class Invoice(BaseModel):
    invoice_number: str
    date: str
    total_amount: float
    line_items: list[LineItem]
    customer_name: str
```

`invoice_number`, `date` and `customer_name` are strings, `total_amount` is a float, and `line_items` is a list of `LineItem` records. This Pydantic model serves as the schema for structured outputs, the feature that makes Claude's response follow a shape you define. In the Anthropic Python SDK, it is passed to `client.messages.parse()` as `output_format=Invoice`.